**System prompt or kickoff message: which file gets the text?**

Two pieces of prose are easy to mix up when Managed Agents are defined in a repo: the agent's system prompt, and the message that begins every deployment run. Both are written as the body of a Markdown file synced by the Anthropic CLI's `ant apply` (`ant` 2.18.0 or newer). The system prompt goes in an agent file such as `agents/summarizer.md`, beneath YAML frontmatter holding the agent config. The run-starting message goes in a deployment file such as `deployments/nightly.md`, beneath frontmatter holding the deployment create body.